Tool output and earlier reasoning are separate kinds of content in a Claude API conversation, and server-side context editing (beta) gives each its own strategy with independent configuration. A developer who wants old tool results cleared reaches for `clear_tool_uses_20250919`. One who wants to manage `thinking` blocks from previous assistant turns reaches for `clear_thinking_20251015`. The API applies either strategy before Claude receives the prompt.